Source profile and significance frame are what separate the `--matter` and `--documents` modes; the timeline, 🔴/🟡/⚪ significance tags, gaps and statement-of-facts variant are common to both. Which mode runs by default depends on the `## Role` value in the plugin's CLAUDE.md configuration file, although the user can pass a flag to change it per run. Users whose role is `solo` or `other` start on `--matter` and are told about both options the first time. These selection rules belong to the chronology skill of the litigation-legal plugin in Anthropic's anthropics/claude-for-legal repository.